Before writing code for an aquarium shop's tank-stocking advisor, a contractor drafts a setup note for the client. It must say how mature the agent feature is, where it sits in the Python SDK, and whether the client's choice of cloud matters.

Claude Managed Agents sessions, each an agent instance within an environment, are in beta under the beta header `managed-agents-2026-04-01`. Python reaches them through `client.beta.sessions`:

```python
session = client.beta.sessions.create(
    agent=agent.id,
    environment_id=environment.id,
)
```

The beta is available on four platforms: the Claude API, Claude Platform on AWS, Claude Models on Google Cloud (Anthropic managed) and Amazon Bedrock. The choice does matter in one case. On Amazon Bedrock, most of the standard session samples need changes and some parts don't apply, so the contractor should read the Bedrock-specific guidance, Claude Managed Agents for Amazon Bedrock, before reusing code like the call above.